Claude Code on the web and Claude in Slack are both off in a Claude Enterprise organization that uses customer-managed encryption keys (CMEK), and enabling either product doesn't override that. After an owner turns on Claude Code on the web, members still can't start new sessions. After an admin turns on Claude in Slack, Claude continues to decline the requests it receives there.